**I always thought VistaPrint was just t-shirts. Is that all its Claude plugin page is about?**

No, t-shirts are only one of the items it names. VistaPrint's listing in the Claude marketplace says the company helps small businesses transform their ideas into custom printed products, and it describes the range as running "from custom t-shirts and storefront signs to premium packaging and marketing materials." By VistaPrint's own description on that page, it does this through "easy-to-use digital tools and expert design support." So shirts sit alongside signage for a storefront, packaging and marketing materials in what VistaPrint says a small business can create with it.